Every Monday, a language-tutoring agent greets a returning student with no idea which verb tenses they struggled with last week. The developer's patch is to paste old notes into the first message by hand.

Memory stores in Claude Managed Agents remove that chore. A memory store is a collection of text documents that an agent both reads and writes, so information persists across sessions. The tutor can record a student's weak spots during one lesson and read them during the next.

The feature also works if the tutoring company uses a self-hosted sandbox, meaning one on its own infrastructure that runs the agent's tool calls. In that arrangement, the company's worker downloads the memory store into the sandbox and syncs it back to the store, which is how notes written locally carry over to later sessions.